**404 after inserting a thread ID into my stream URL**

*Took my working Claude Managed Agents stream URL, added `/threads/{thread_id}` before `/events/stream`, got a 404. IDs are correct.*

The path you built does not exist. In Claude Managed Agents (beta), the `/events/stream` suffix belongs to the session-level stream alone, and a single thread's stream drops the `events` segment:

```text
Session-level:  GET /v1/sessions/{session_id}/events/stream
Session thread: GET /v1/sessions/{session_id}/threads/{thread_id}/stream
```

Change the ending from `/threads/{thread_id}/events/stream` to `/threads/{thread_id}/stream`. If the 404 persists, check the IDs again and confirm that the request carries the managed-agents beta header, `managed-agents-2026-04-01`. Thread endpoints are beta-gated, so a request with no such header also gets a 404.